Client-side fallback is the pattern to use for fallback on Claude Models on Google Cloud (Google managed), the Claude offering that Google operates as part of Agent Platform. It stands in for server-side fallback, which is requested with the `fallbacks` parameter and which this offering doesn't support. Code that relies on `fallbacks` needs the client-side pattern once it runs against the Google managed offering.